# Reference: the files worth keeping when you run axt-verify

Running `axt-verify` against the Access Transparency transparency log (beta) leaves you with several kinds of file. Each answers a different question later.

**Saved checkpoints.** A checkpoint is the log's signed commitment to all entries so far. `--save FILE` writes the one a run verified, verbatim. Archive it, daily for example, in storage you control, since your own record of what the log said is the strongest evidence available. Passing it back with `--from FILE` requires the log to prove that it still extends that checkpoint. Even months later, a consistency proof must connect the archived tree size to the served checkpoint, or verification fails.

**Checkpoints signed by a retired key.** Do not discard these. After a planned rotation, earlier keys remain in the verifier key set and the archive keeps verifying. Supply such a file with `--from-trusted` rather than `--from`.

**Exported events.** Events exported from the Activity Feed are valid input to `axt-verify events FILE`, which proves at any later date that your copies are committed under the current checkpoint. That command does not read the feed again, so the export also serves as the baseline for comparing a later re-export of the range.

**A state file copy before an upgrade.** An inclusion proof that fails to reproduce the signed root hash gives exit status `1`. A release that cannot rebuild a leaf version (an entry format) fails every event with that version. If all new events fail at once on an older release, copy the state, keep the output, and run the newest release on the original:

```bash
cp "$STATE_FILE" "$STATE_FILE.copy"
go install github.com/anthropics/axt-verify/cmd/axt-verify@latest
axt-verify --org "$ORG_UUID" --state "$STATE_FILE" run
```

If you were already on the newest release, or the failures survive the upgrade, treat it as a security finding.